# Design Note: Write Access in Claude Tag Connectors

Claude Tag connectors give Claude credentials for acting in outside tools from Slack channels. Of the six common connector categories, only two are recommended for read and write access: code and issue tracking. The other four (knowledge and docs, data warehouse, monitoring, go-to-market) are recommended as read.

**What the code category adds.** The capabilities depend on the host.

| Host | Mechanism | Capabilities |
| :- | :- | :- |
| GitHub | Claude GitHub App | Branches, pull requests, review, CI follow-up |
| GitLab | GitLab API | Issues, merge request comments, pipeline checks |

**What the issue tracking category adds.** With Linear, Asana, or Jira connected for read and write, Claude can file tickets and post status updates where the work lives.

**Who can exercise the access.** A connected credential is Claude's account in the tool, not the admin's. Anyone in a channel where the connector applies can use it through Claude, so a Jira credential that can write is available to everyone in that channel. The credential should therefore belong to a dedicated identity that the admin controls, created specifically for the agent. A personal login and a shared bot key are both the wrong choice.

**Where the limit is enforced.** Claude can never exceed what the key allows. A read-only key for Snowflake or Sentry keeps Claude to reading in that tool, so admins should grant read-only wherever read is the recommended level.